**I changed the SSH client setting yesterday, and one user's Claude Desktop session on Windows is still on the old client. Can I force the switch, and is that safe?**

Have the user quit Claude Desktop and open it again, which applies the `sshTransport` change right away. The delay you're seeing is expected: a connected host holds on to its SSH client until the connection drops, and that can take days. The restart carries one risk. After reopening, the app can fail to rejoin the engine for that SSH remote session, and if a turn is still running on the host, it gets cut short. Ask the user to check for a turn in progress before quitting.